**I look at my posting schedule in Trello. How does Claude remember that from one session to the next?**

In Anthropic's Small Business plugin, the social-content-engine skill keeps its working record in a file named `content-calendar.md` in the working folder. A `Home:` line at the top of that file records where the owner views the calendar, and it takes one of three values:

```
artifact
notion: <page name or link>
trello: <board name>
```

The first, `artifact`, is the default. Claude is told to read that line first on every run and to update that home only, never a second one. For you the line would name your Trello board. A file with no `Home:` line is treated as having the artifact as its home.